**Which products the published Claude Opus 5.5 system prompt applies to**

The published system prompt for Claude Opus 5.5 is the prompt that this model uses on claude.ai and in the Claude apps. Those products define its scope: the text shows what Claude Opus 5.5 runs with there. Anthropic makes it readable in the Claude Platform docs at https://platform.claude.com/docs/en/release-notes/system-prompts/claude-opus-5-5. It is a different document from the system card, which covers the model's safety evaluations and deployment decisions.